A platform lead at a logistics company is deciding whether to build internal tooling on the Model Context Protocol (MCP). His director asks two questions: what happens if the people running the project step away, and who is allowed to change the project's own rules?

SEP-2085, created 2025-12-05 and now Final, answers both. It established formal procedures for two cases. One is Lead Maintainer succession, the transition that takes place when a Lead Maintainer leaves their role. The other is amendment, the requirements for proposing and approving changes to the governance structure itself.

The SEP specified that these be added to the MCP Governance document as two new sections, titled Succession and Amendment. The platform lead can point his director to those sections, noting that SEP-2085 records the design as accepted and does not reflect later changes.